**inventory-planner: default reorder target**

By default, the inventory-planner skill in Anthropic's Small Business plugin sizes a reorder at 60 days of cover plus the lead time, calculated on the item's 28-day sales rate (units per day over four weeks). It then adjusts for pack size, minimum order quantity, and what is already on order. Lead time is part of the target because the stock has to last from the day it lands until the next order lands. Omitting it runs the item short by exactly that many days every cycle.